A freelance developer has built a virtual book club site with meetings inside the page. Members get the message "Your browser doesn't support gallery view", and he wants to know what to change first.

The first fix is in how the app is served. The partner-built Zoom plugin for Claude, in the anthropics/knowledge-work-plugins repository, includes a Zoom Meeting SDK Web reference on SharedArrayBuffer and gallery view. Its first step is to serve the app with the required COOP/COEP headers so that `crossOriginIsolated` can become true. According to that reference, missing cross-origin isolation causes many gallery view and performance issues, and these headers are what let the browser report the page as isolated.

The wording is "can become true", and some iframes and proxies can still break isolation. After adding the headers, he checks the value in the DevTools console:

```js
window.crossOriginIsolated
```

It should be `true`.